Darnell, a freelance developer, has been hired to connect a tutoring company's booking system to Zoom. He is ready to write code but hasn't settled how the app will get permission to act on Zoom.

According to the preflight runbook of the `general` skill in the Zoom plugin for Claude, that decision comes first. Its credentials step says to validate the OAuth model selection, User OAuth versus Server-to-Server OAuth, before implementation. It also says to ensure that the required scopes, the permissions the app requests, are documented in each use-case.

So Darnell confirms which of the two models fits the project and records the scopes separately for each use-case, such as creating a lesson meeting. The plugin's `/setup-zoom-oauth` workflow covers choosing the auth model, scopes and redirect flow for a Zoom app.